**`bundle_credential`, `apc_` and `capp_`**

`bundle_credential` is the `type` value of the object returned by Update Bundle Credential, a beta Claude API endpoint for Claude Tag. The object represents a secret that a Bundle holds for an outside service. Its `id` starts with `apc_`, and its `bundle_id`, which identifies the owning Bundle, starts with `capp_`. An excerpt of the example response shows all three:

```json
{
  "id": "apc_01SvpyRQK3nN6eH9uhRA7n1q",
  "bundle_id": "capp_011CZkZjLP1cWxj5EtMmdgbq",
  "type": "bundle_credential"
}
```